**How the Zoom Plugin's Electron Setup Guide Divides Client and Backend**

Anthropic's knowledge-work-plugins repository on GitHub includes a partner-built Zoom plugin, a Claude plugin for planning, building, and debugging Zoom integrations. Inside its meeting-sdk skill is a Setup Guide for using the Zoom Meeting SDK with Electron. The guide describes its own scope in one sentence: "This guide focuses on integration structure, not one-click install scripts." It tells a developer which pieces an integration needs and where they belong.

That structure shows first in the prerequisites, of which there are three. A developer needs an Electron and Node toolchain that is compatible with whichever SDK package has been chosen. A native build toolchain is also required, because Node addons have to be compiled. The third prerequisite sits outside the desktop application: a backend endpoint for SDK JWT signing. A JWT, or JSON Web Token, is a signed token.

The backend prerequisite lines up with the first rule of the guide's security baseline, which reads "Keep SDK secret off client." The client is not where the SDK secret lives, and the guide assigns both the generation and the signing of SDK JWTs to a backend endpoint, which its checklist says should be secure. An integration built to this guide therefore has a server-side component from the outset, alongside the Electron application.